Card messages from a florist's ordering assistant still come out too long, although the developer shortened the instructions of the message-writing helper yesterday. New sessions behave as if the edit never happened.

This is version pinning in Claude Managed Agents (beta). A lead agent's configuration, including its `subagents.predefined_agents` list, is snapshotted when the lead is created or updated. Each referenced agent stays at the version resolved at that moment and does not pick up later changes to its definition.

To delegate to the edited helper, update the lead agent so that `subagents.predefined_agents` references the newer version. In Python, the entry looks like this:

```python
{"type": "agent", "id": card_writer.id, "version": card_writer.version}
```

An entry sent without `version` is pinned to the helper's latest version at the time of that update.